**Q: After pointing our service at Claude Fable 5.2, some short requests started creating cache entries that never did on Claude Opus 4.8. Nobody touched the caching code. Bug?**

No, that's expected. Prompt caching has a minimum cacheable prompt length, and it differs between the two models:

| Model | Minimum cacheable prompt |
|---|---|
| Claude Opus 4.8 | 1,024 tokens |
| Claude Fable 5.2 | 512 tokens |

A prompt of, say, 900 tokens fell under the Claude Opus 4.8 threshold, so it was too short to cache. The same length clears the Claude Fable 5.2 threshold and can create a cache entry without any change to your code. As part of the migration, review prompts that sit near the minimum: anything of 512 tokens or more can now be cached, while prompts below 512 tokens remain too short.